An engineer on a customer support team estimates prompt size by dividing character counts by a number he picked himself. His estimate covers the chat history but ignores the instructions and function definitions that travel with it.

The Claude API's beta endpoint `POST /v1/messages/count_tokens` gives a real count without creating a message. It returns a `BetaMessageTokensCount` object, and the number he needs is `input_tokens`: the total number of tokens across the provided list of messages, system prompt, and tools. A successful response looks like this:

```json
{
  "context_management": {
    "original_input_tokens": 0
  },
  "input_tokens": 2095
}
```

Because `input_tokens` is a single total, he sends `messages`, `system` and `tools` together in one request, along with the `model`, and reads one figure that covers all three.